**Fair treatment and clear reasons in content moderation**

Inconsistent or biased moderation decisions can undermine user trust, while transparency about decisions helps build it. A platform therefore benefits from a moderator that treats content evenly under complex guidelines and can explain each call to users or regulators. Both abilities are found in Claude, whose reasoning supports uniform application of the rules and which can produce detailed and coherent justifications.